Error asymmetry in the model × effort cost walk for Claude apps means that a false pass costs more than a false fail. A lucky pass of the eval's quality floor sets the incumbent cost c* and prunes the true winner. A lower tier failing afterward says nothing about whether the pass above it was real, and the final confirm catches the mistake only once the pruned cells are gone. A false fail merely sends the walk one cell right, to higher effort.